A logistics company lets Claude query its internal shipment-tracking server through an MCP tunnel in Claude Enterprise. After a security scare, the platform engineer wants to know whether somebody added credentials that don't belong. She knows what runs in the clusters, but someone else manages the organization's settings.

The compromise response for MCP tunnels includes a check of each tunnel that splits the work between two people. The engineer who runs the tunnel stack lists the certificate authorities (CAs) that should be there, starting by printing the CA fingerprint of each install. She hands that list to an Owner or Primary Owner, who opens the tunnel's page, compares the list with **Certificates**, and checks each token. The purpose is to find a certificate or token that is unknown, meaning no cluster or host uses it and no Owner recognizes it.